Asking for `latest` does not work when downloading a plugin archive; the request has to name one exact Plugin Version by an ID that starts with `pluginver_`. The Plugin itself is identified by an ID starting with `plugin_`. In the Download Plugin Version Archive route of Anthropic's Plugins API (Claude Enterprise only), `/v1/organizations/plugins/{plugin_id}/versions/{version}/content`, those two IDs fill the `version` and `plugin_id` path parameters.